When a Zoom Video SDK app on Android shows no local video or produces no local audio, two areas are worth inspecting: access and order. On access, the app's runtime permissions and OS-level privacy controls should be checked. On order, the start media calls should be made only once joining the session has succeeded. Both checks are recommended by the partner-built Zoom plugin for Claude in Anthropic's knowledge-work-plugins repository, in the part of its Android common-issues guide titled "Local video/audio not starting".